Creating the missing deployment in the Microsoft Foundry resource is one way to get the Claude Code CLI's requests to match a deployed model. The alternative is to set or pin the model to the name of a deployment that already exists, for example through `ANTHROPIC_DEFAULT_SONNET_MODEL` for a Sonnet model. Either action fixes a mismatch between the model name Claude Code sends and the resource's deployments, which can surface as `DeploymentNotFound`, `There's an issue with the selected model`, or `The model <model> is not available on your foundry deployment`.